**CPU request and limit for a Claude Code self-hosted runner**

The CPU request and CPU limit suggested for one session on a Claude Code self-hosted runner are 2 CPUs and 4 CPUs. The runner is the process that runs cloud sessions inside your network in a self-hosted environment, in public beta on Team and Enterprise plans. The gap between the two values lets a session burst above its request during builds. When the container reaches the CPU limit, the kernel throttles it rather than killing its processes, so sessions slow down but continue. Treat both numbers as starting values rather than requirements.